Each identifier from an Azure setup for Claude API federation shows up in the managed identity's token. The tenant ID appears in `tid` and inside `iss`, which reads `https://login.microsoftonline.com/<TENANT_ID>/v2.0`. The identity's object ID fills both `oid` and `sub`, and its client ID fills `azp`. The audience registration's `<APP_ID>` is in `aud`, and an `exp` claim is present too. Decode a real payload to confirm what the Anthropic federation rule has to match, because v1.0 tokens, which a reused registration may emit, differ in names and values. This layout is the v2.0 Microsoft Entra token, marked `"ver": "2.0"`.